An API key with the `read:analytics` scope is the credential for reading token usage history from the legacy Claude Enterprise usage report. The plan matters as well as the key, because the report is offered to organizations on a Claude Enterprise plan. Those two requirements, the Enterprise plan and the `read:analytics` scope, govern calls to the Claude API endpoint Get Token Usage Over Time, `GET /v1/organizations/analytics/usage_report`.